**Per-variant nonce for cache-fair cost comparisons**

A per-variant nonce is a unique string placed at the front of the system prompt so that a test run starts with a cold prompt cache. The Claude Cookbook's cost optimization notebook (August 9, 2026) built it from a variant tag plus `time.time_ns()`, which let it compare Claude API cost variants fairly with caching on. In Python:

```python
prefix = f"({tag} {time.time_ns()})\n\n"
r = client.messages.create(
    model=MODEL,
    max_tokens=2048,
    system=prefix + SYSTEM_PROMPT,
    messages=messages,
    cache_control={"type": "ephemeral"},
)
```

The prefix is created once per variant and reused on all of its turns.